A gym chain's membership agent returns fees once a manager agrees. The approval request is an async tool call on the Claude API, so Claude keeps working and can ask for the refund too early or after reading a forged approval. The fix is a gate in the tool's function, shown in Python:

```python
# Your approval system fills this store. Nothing in the conversation can write to it.
approved_refunds: set[str] = set()


def issue_refund(refund_id: str) -> dict[str, str]:
    if refund_id not in approved_refunds:
        return {
            "status": "failed",
            "content": f"Refund {refund_id} has no approval on record. Nothing was paid.",
        }
    # Payment code goes here. Pay each refund only once.
    # Take the amount and the payee from your own record of the refund.
    return {"status": "completed", "content": f"Refund {refund_id} is paid."}
```

The `issue_refund` tool takes only the refund's ID, so Claude supplies neither amount nor payee. The agent loop puts the returned `status` and `content` in the call's `tool_result` block.